**Q: Our MDM profile says `remoteFileDownloads` is `none`, yet people still download PDFs from the SSH host. The same profile has our bootstrap keys. What did I miss?**

Check whether your bootstrap response includes the key. Once a Claude Desktop profile holds any key beyond app-behavior keys, such as a bootstrap or inference provider key, a bootstrap server or Enterprise Admin Console that leaves `remoteFileDownloads` out overrides the profile's value. The key then counts as unset, and on a device with a managed profile an unset key means `limited`, which permits `.pdf` files up to 25 MiB.

Set the same value in the console or in the bootstrap response, where it goes inside `codeSurface`:

```json
{
  "codeSurface": {
    "remoteFileDownloads": "none"
  }
}
```

Also confirm that devices run Claude Desktop 5.1231.0 or later, as earlier versions don't read the key.